**What `install-agent-sandbox.sh` does**

`install-agent-sandbox.sh` sets up the Agent Sandbox controller for self-hosted Claude Managed Agents sandboxes on Kubernetes clusters other than GKE. It downloads the release's manifest and refuses it if the SHA-256 is not the recorded one. It then applies the manifest with the controller's image pinned by digest and waits up to three minutes for the controller to start. The script needs `kubectl`, `curl`, `awk`, `mktemp`, `tr` and either `sha256sum` or `shasum`.